**Scope `"drop_block"` to the conversation that failed**

`prefix_mismatch_behavior: "drop_block"` recovers a Claude API conversation that received a prefix check 400 error, raised when content before a thinking block changed. Send it on that conversation's later requests, because the setting acts only on the request carrying it. The API drops the invalid blocks and the request succeeds. Dropping thinking has a cost, so don't apply the value to all conversations to hide errors. A Python example with the beta header, where `history` is the affected conversation:

```python
response = client.beta.messages.create(
    model="claude-opus-5-6",
    max_tokens=16000,
    thinking={
        "type": "adaptive",
        "block_binding": {"prefix_mismatch_behavior": "drop_block"},
    },
    messages=history,
    betas=["thinking-binding-controls-2026-08-01"],
)
```